**On a huge codebase, I'd expect the Claude Security plugin's attack surface reduction stage still to demand a trace for each claim instead of estimating. True?**

True. The Default Attack Surface Reduction stage of the plugin's attack-surface-analysis skill tells Claude to track every code path at the scale of the whole codebase, and scale does not relax the standard of proof. Each claimed candidate, meaning code said to be reachable by default but unused by default functionality, needs a recorded reachability trace that starts from a named entry point. A candidate whose trace can't be completed is marked unproven. Unproven candidates are excluded from all counts and listed separately, so they don't contribute to the stage's measurements.